The job an Agent Skill handles is sometimes the entire request and sometimes just one link in a longer chain of steps. An author needs to know if the agent still recognizes the skill as relevant in the second situation, where its task is buried among others. The way to test this is to mix multi-step workflows with single-step tasks among the should-trigger eval queries, which are the prompts labeled as ones that ought to load the skill.